**Briefing: Adspirer Retail Media Ads for Agencies and Brands**

**What it is.** The Claude marketplace on claude.com lists Adspirer Retail Media Ads as a plugin that acts as a retail media agent for Amazon Ads, also written as Amazon Advertising, and for Walmart Connect. In the listing's description, it is an AI performance marketer for retail advertising that works like one of the user's team members.

**Who it is for.** Both agencies and brands are the intended users. The plugin manages multiple accounts and multiple marketplaces, and a user can switch between brands and accounts within the conversation. Client reporting extends across an agency's whole book.

**What it measures.** Analytics span these metrics:

- ACoS (advertising cost of sales) and TACoS (total advertising cost of sales)
- ROAS (return on ad spend)
- CPC (cost per click) and CTR (click-through rate)
- conversion rate, impression share and spend

Three kinds of reporting accompany them. Wasted-spend audits and search-term reporting are there, in the listing's words, "so you know where every dollar went". Placement-level reporting shows where impression share is being won and where it is being lost.

**Walmart coverage.** On Walmart Connect, the agent runs Sponsored Products campaigns across Walmart Marketplace. It offers item-level targeting, manages keywords and bids, and applies the budget pacing and wasted-spend controls that it uses for Amazon Ads.